A freelance grant writer works on one long application over several weeks in Cowork, and each new session begins with her retyping what was settled the time before: which budget figure was chosen, which drafts were edited, which approach failed. She wants those details to carry over on their own.

Cowork Memory, a plugin listed in the Claude marketplace, addresses this problem. It provides persistent memory across Cowork sessions, meaning context that remains available after a session ends. According to its listing, the plugin "automatically recalls past decisions, file changes, insights, and errors so you never lose context between sessions." Those four kinds of information match what the grant writer keeps repeating. To get the plugin, she opens the Cowork Memory page in the marketplace and selects "Add to Claude."